Session, agent, and environment IDs accompany each call that a self-hosted Claude Managed Agents server makes to the Claude API. The call carries the ID of the session it belongs to, the ID of that session's agent, and the ID of that session's environment. These identifiers come on top of the content of every model call, which is the conversation so far, including tool inputs and tool results. The Claude API is the default inference provider for your server.